A museum volunteer preparing exhibit labels asks Claude when a little-known local mill opened. The answer reads as certain, yet the curator later finds that the year is wrong. Claude occasionally generates information that is plausible and sounds confident but is incorrect, especially with specific facts or niche topics, and an exact date about an obscure mill is both.

Because the labels will be printed and mounted, he treats them as high-stakes work and takes three steps:

- He verifies the key facts independently, checking dates and names against the museum's archive.
- He asks Claude to cite sources or to indicate its confidence level.
- He enables web search so that Claude's responses are grounded in current information.

A confident tone in Claude's answer doesn't show that a fact is correct.